**The computer use tool schema**

The computer use tool schema is a special, minimal tool description that a developer sends to Claude to enable computer use, the capability in which Claude requests actions on a computer interface. Behind the scenes, this small schema is automatically expanded into a detailed specification. The expanded version includes all the computer interaction capabilities Claude needs, so the developer supplies only the short form.